**Discovering the tools an MCP server offers**

A Model Context Protocol (MCP) client that wants to know which tools exist on a server receives them in a `tools` array. In the example result for version 2026-07-28, that array sits beside `"resultType": "complete"`, `"nextCursor": "next-page-cursor"`, `"ttlMs": 300000` and `"cacheScope": "public"`, since the operation supports both pagination and caching. The client obtains this result with the following JSON-RPC message, shown without the required `_meta` fields that a real request MUST add:

```json
{"jsonrpc": "2.0", "id": 1, "method": "tools/list", "params": {"cursor": "optional-cursor-value"}}
```

The discovery method is `tools/list`.